SEP-2149, created 2025-01-15 and marked Final, places both Model Context Protocol (MCP) group types in one governance framework. Working Groups (WGs) produce deliverables and Interest Groups (IGs) facilitate discussion, yet they share operational needs: leadership, meeting requirements, communication channels and escalation paths. The unified framework ensures consistency and spells out where IGs have lighter requirements, namely no formal decision authority, no deliverables tracking and no quarterly reporting.